**Q: I turned on programmatic tool calling, so Claude's code runs my tools in the sandbox now, right? Can I delete my tool-running loop?**

Keep the loop. With programmatic tool calling (PTC) in the Claude API, Claude writes code that requests your tools from the code execution environment, but your client still executes them. The Claude Cookbook's PTC tutorial (November 24, 2025; Anthropic Python SDK 0.72 or later, beta Messages API with the `advanced-tool-use-2025-11-20` beta) handles each request like this, where `tool_functions` maps tool names to local Python functions:

```python
if response.stop_reason == "tool_use":
    for block in response.content:
        if isinstance(block, BetaToolUseBlock):
            tool_name = block.name
            tool_input = block.input
            tool_use_id = block.id
            result = tool_functions[tool_name](**tool_input)
```

The name selects the function, the input supplies its arguments, and the ID goes into the `tool_result` that you send back.